In a Claude Messages API request body, `service_tier` tells the API which service tiers that request is allowed to use. Service tiers are the levels of prioritization Anthropic applies to requests, and the feature as a whole is marked legacy. Only two values are accepted:

- `"auto"`, the default, draws on Priority Tier capacity (committed, prioritized throughput) if any is available and otherwise uses the organization's other capacity.
- `"standard_only"` keeps the request on standard tier capacity.

Priority Tier commitments are no longer sold, so the choice matters to organizations that already hold one.